**Deciding whether to prompt the user to act**

Diego designs the account screen for a budgeting app built on the Claude API. When Anthropic has limited a user, he wants to show "you can fix this now" only if it is true.

He reads the `action` field of the `restriction` entry in the user profile's `enforcement_actions` array. A restriction means Anthropic has limited how it serves the end user until the action is resolved. The field gives the next step. `verify` means the end user can clear the restriction now by passing an identity check. `null` means there is nothing the end user can do now to clear it, which includes the period while Anthropic reviews an identity check the end user submitted.

Diego shows his prompt only for `"action": "verify"`. The `enforcement_actions` array is absent under the `user-profiles-2026-09-04` and earlier beta headers.